Moving PHP streaming code for the Claude API from `$client->messages` to `$client->beta->messages` changes which classes the event loop should test with `instanceof`. Imports such as `Anthropic\Messages\RawContentBlockDeltaEvent` and `Anthropic\Messages\TextDelta` belong to the non-beta path. On the beta path, the Claude PHP SDK's events and deltas are the `Beta`-prefixed classes found in `Anthropic\Beta\Messages`.